`too_many_requests`, `max_uses_exceeded`, and `unavailable` are three values the Claude API's web fetch tool can place in the `error_code` field of a failed result. `too_many_requests` means a rate limit was exceeded. `max_uses_exceeded` means the maximum number of web fetch tool uses was exceeded. `unavailable` means an internal error occurred. All three come back inside the body of a 200 response, in a `web_fetch_tool_result_error` object.